Users waiting on a Claude-powered app can be told which tool Claude picked the moment that tool's name comes through from the Messages API. The feature that makes this early display possible is streaming. A frozen spinner is one of the problems that can appear after basic tool use works, and Claude Academy's "Tool use with the Messages API" lists showing the chosen tool through streaming among the skills it teaches.